**Q: Our migration script deletes and recreates customer records every release, about weekly. Would that matter for the user profiles behind our EFS offering?**

It would if the script leaves customers on a different user profile each time. When you offer Enterprise Frontier Safeguards (EFS) to your own customers, each end customer's user profile is supposed to stay the same. Where a change is truly needed, the limit is one change for that customer in any 30-day period.

A weekly release that reassigns profiles would pass that limit on its second run. Adjust the script so the link between an end customer and its user profile survives the migration, and treat a profile change as a rare, deliberate action whose date you record.